Yuki's agency has written its own skills for building client websites, kept in `.claude/skills/` and `.claude/commands/`, plus a few from installed plugins. She wants her designers to work with only those, and she has been reminding them to ignore the ones bundled with Claude Code.

An environment variable replaces the reminders. `CLAUDE_CODE_DISABLE_BUNDLED_SKILLS` set to `1` removes Claude Code's bundled skills and bundled workflows. The agency's material is untouched: skills from installed plugins, from `.claude/skills/` and from `.claude/commands/` keep working.

Each designer can add it under the `env` key of `~/.claude/settings.json`, where it applies every time `claude` runs:

```json
{
  "env": {
    "CLAUDE_CODE_DISABLE_BUNDLED_SKILLS": "1"
  }
}
```

The `disableBundledSkills` setting is equivalent, if Yuki prefers that form.